Claude Platform on AWS and Claude Models on Google Cloud (Anthropic managed) both offer batch processing for Messages API requests, matching the Claude API. Batch processing is delivered through the Message Batches API, which processes many Messages requests asynchronously. Its status is stable on each of the three platforms, and each one supports all models. Managed Agents remains outside this support, since batch processing is not available for it.